Producing an on-brand slide deck, one-pager or other asset no longer requires a design ticket at AirOps, a marketing content startup, because the company packaged its entire visual and web design system into a skill shared across the organization. A skill is a folder of instructions, scripts and resources that Claude uses for a specific task. While creating, employees can also draw directly on brand voice and visual guidelines, product knowledge and knowledge base content, and that access comes through the AirOps MCP connector.